**I assumed Helm or Argo CD rejects an unsigned MCP tunnel release automatically. Is a manual check really needed?**

Yes, it is. Anthropic's release workflow does sign the Claude Enterprise MCP tunnel artifacts: the Helm chart, the `tunnel-gateway` image, and the `tunnel-client` image. Helm, Argo CD, and Docker don't check those signatures, though, so a successful pull or sync tells you nothing about them.

Run the check yourself with cosign, version 3 or later, covering both the signatures and the provenance. It isn't a one-time task. Do it ahead of every install and every upgrade.